Where the containers will run determines the setup tool for a Claude Enterprise MCP (Model Context Protocol) tunnel. A Linux host calls for Docker Compose, while a Kubernetes cluster calls for Helm. In both cases the team deploys a handful of containers from Anthropic's published images, together known as the tunnel stack. The word for a single such deployment, on one host or in one cluster, is an install.